**Last I knew, Claude's audit logs didn't record organization data exports at all. Still true?**

That changed on July 15, 2025, when two events were added to the Claude Enterprise audit logs. `org_data_export_started` is recorded when an organization data export starts, and `org_data_export_completed` is recorded when it completes. Neither has an entity type, so filter on the `event` column to find them. A data export is separate from an audit log export: data exports are how Primary Owners get chat inputs and outputs, while audit logs leave out the titles and content of chats and projects. Audit logs are available only to Enterprise organizations.